**Overriding the telemetry content length limit**

The content length limit on OpenTelemetry data from terminal Claude Code can be set centrally so that it takes the place of any value chosen by a developer or configured on the computer. The control is **Telemetry attribute length limit** in the Enterprise Admin Console (**Desktop 3P > Telemetry & updates**), honored from Claude Code 2.1.339 onward and disregarded by older releases. Setting it has a side effect: prompts, tool errors, and `tool_parameters` are then sent without any length cap, regardless of a limit defined on the computer.